**Q: Does Anthropic's SDK have anything that executes my functions for Claude and reports back by itself, or is that third-party territory?**

The SDK has it: the tool runner. With the tool runner on Claude Platform, the SDK runs your tools and sends their results back to Claude automatically.

It replaces the round trip you would otherwise code for client tools, the tools that execute in your application. Done by hand, that means sending a request with your tool definitions, finding the `tool_use` block in Claude's response, running the function, and making another request with a `tool_result` block. Both approaches are available, so pick the tool runner when you want to skip writing those steps yourself.